**Writing a Request for an Agentic Coding Tool**

Agentic coding tools differ from basic code completion because they take in broader context and carry out multi-step tasks. Claude Code, Anthropic's agentic coding tool, understands a codebase, edits files and runs commands. In its article "How to scale agentic coding across your engineering organization," Anthropic says that agentic coding shifts software development from writing every line to guiding implementation. The article's advice on wording a request covers order, vocabulary and examples.

*Order.* Anthropic advises putting the high-level goal first and the implementation details after it. A developer who opens with "Build a REST API for user management" and then lists the specific endpoints and requirements gets better results than one who mixes everything together.

*Vocabulary.* Specific technical language is preferred over vague terms. Anthropic contrasts two requests about performance: "Optimize the database query to reduce response time from 2 seconds to under 500ms" beats "make it faster." The first names the thing to change, the current figure and the target, while the second names none of them.

*Examples.* A request should show what success looks like. Anthropic offers two templates, "Follow this existing API pattern [paste code]" and "Use this coding style [share guide]," in which the bracketed part is replaced by real code or a real style guide. The article says that these give clearer direction than abstract requirements.

The same article applies the shift toward guiding implementation at the level of the organization. It reports that the organizations that see good results focus on building foundations rather than rushing deployment.